Separating read-only operations from the rest in an IAM policy for Claude Platform on AWS can be done with two wildcards, `Get*` and `List*`. This works because the verbs in the action names were chosen so that those two patterns draw a clean read-only line. Names such as `GetSession` and `ListSessions` show the pattern of a verb followed by a noun, which is the AWS `VerbNoun` convention.